**Q: A coworker insists that the 5.5 versions of Sonnet and Haiku aren't on Bedrock's Messages API endpoint at all, and that we're stuck with Sonnet 5 and Haiku 4.5. True?**

No. Amazon Bedrock's `bedrock-mantle` endpoint serves Claude Sonnet 5.5 as `anthropic.claude-sonnet-5-5` and Claude Haiku 5.5 as `anthropic.claude-haiku-5-5`. What separates them from the pair your coworker named is access. Claude Sonnet 5 (`anthropic.claude-sonnet-5`) and Claude Haiku 4.5 (`anthropic.claude-haiku-4-5`) are open to every Amazon Bedrock customer. For Sonnet 5.5 and Haiku 5.5, check the access criteria on the Amazon Bedrock model access page in the AWS console, since Amazon Bedrock sets those criteria model by model.